# Self-test: will the API accept this `system.message`?

In Claude Managed Agents (beta), `system.message` is the event that updates an agent's system-level guidance after a session has begun. Predict the outcome of each case before reading the answer.

**1. The agent's primary model lacks support for mid-conversation system injection.**

Rejected. The API returns a validation error named `model_does_not_support_mid_conversation_system`.

**2. The primary model supports it, but one subagent runs on a model that doesn't.**

The subagent's model causes no rejection. The event is delivered to the primary thread alone, so subagent models are never checked.

**3. The primary model lacks support, but every subagent model has it.**

Rejected with the same validation error as in case 1, because the primary model is the only one that counts.

**4. The model is supported. The session has no async tools and is idle with the stop reason `requires_action` (a tool call is pending). The request holds only the `system.message`.**

Rejected until you resolve the pending tool events. Adding a `user.message` doesn't help.

**5. Same session, but the request holds a tool result event and then the `system.message`.**

This is the order that the state requires: the system message trails the tool result in one request.

**6. The session has async tools and is idle with `requires_action`. The request holds a `user.message` and then a `system.message`.**

A session with async tools can accept this combination.

**7. Which needs justify the event at all?**

On a supported model, use it for guidance that changes mid-session: a new persona, constraints that have been revised, or context that your application fetched at runtime.